**Is setting up Workload Identity Federation worth it for an MCP tunnel on Kubernetes, or is it only a nicer install?**

It changes the upkeep for as long as the tunnel runs. Anthropic's Helm chart for MCP tunnels (research preview on Claude Platform) has two provisioning modes.

With programmatic access, where the chart's setup component authenticates through Workload Identity Federation, the tunnel token is rotated atomically through `helm upgrade`, and a CronJob renews the server certificate.

Without programmatic access (`setup.enabled: false`), those jobs are yours. You click **Rotate token** in the Claude Console, sign each new server certificate with `openssl`, and update the Kubernetes Secrets that hold the token and the certificate. In either mode you remain responsible for monitoring certificate expiry and confirming that renewal completed.